An IT engineer at an architecture firm handles a steady flow of new hires, contractors, and departures. Each change means updating the firm's Claude Enterprise (claude.ai) organization by hand, and he wants his onboarding script to do it instead.

The Admin API covers this. User management for Claude Enterprise arrived on July 14, 2026, in beta for every Claude Enterprise organization. For a new hire, the script can send an invite, and it can withdraw that invite if plans change. For existing staff, it can list members, find one by email address, and change that person's role. When someone leaves, it can remove the member. The script can also manage groups and who belongs to them, which suits project teams. Custom roles can be read through the API, so the script can see which ones exist.